Rashid's onboarding workflow tries to switch Claude on in a new Slack channel and receives a bare `404`. His error handler looks for an explanation and logs nothing useful.

The Claude Tag API, in beta for Claude Enterprise organizations, puts a code in `error.details.error_code` for some errors, though not for all. A `404` that has no code calls for a short checklist:

- Check the IDs in the request. The Slack workspace ID should be the one that starts with `T`; if the browser address shows an ID starting with `E`, open Slack with the workspace's own URL.
- Check the `anthropic-beta` header, whose value is `experimental-claude-tag-2026-10-21`.
- When setting up a channel with `POST /slack_channels`, also check that Claude's Slack app is installed and can see the channel.

If Rashid's channel is private, someone has to add Claude to it in Slack before setup.